**Q: I only have a Linux box. I believe the Windows branch of claude-agent-sdk-python's download script can't be reached there unless I fake the platform. True?**

True. That branch is guarded by `platform.system() == "Windows"`, so an ordinary run on Linux never enters it. The repository's `verify` skill handles this with a small runner that patches the check:

```python
patch.object(m.platform, "system", return_value="Windows")
```

The runner is paired with a stub `powershell` executable, which reads the `-Command` text it is given and honours `$env:CLAUDE_CLI_INSTALL_SCRIPT`. Don't generalize the trick to other tests of the build scripts: the skill calls this "the one place where forcing the platform is legitimate."